The Tasks and Events Working Group of the Model Context Protocol (MCP) counts an accepted SEP, a specification proposal, among its success criteria. That SEP has to define two things: the trigger/callback mechanism and its subscription lifecycle. The mechanism is a standardized callback, using webhooks or something similar, that lets MCP servers push notifications to clients when new data is available. The criterion calls for the SEP to be accepted.